# Glossary for running the Anthropic Terraform provider

The terms below appear in day-to-day work with the `anthropics/anthropic` provider for Claude Platform.

**Drift.** A change made outside Terraform. Two scheduled commands catch it, and they share one schedule: `terraform plan` and `terraform plan -refresh-only`. The second one displays a federation rule that a person enabled in another workspace, provided that nobody has run `terraform apply` since that happened.

**Ephemeral variable.** A variable declared with `ephemeral = true`. Any variable without that setting has its value written into a saved plan.

**Write-only argument.** A provider argument whose name ends in `_wo`. Vault credentials and a deployment's GitHub repository take their secrets this way, and `anthropic_beta_telemetry_destination` has `headers_wo` for request headers. The variables that supply these arguments should be ephemeral.

**Remote backend.** The place where Terraform state is stored. For this provider it should offer encryption, versioning, access logging, access control and locking, and read access should go to the applying pipeline alone. HCP Terraform is one example. GCS paired with a customer-managed key is another, and so is S3 combined with a KMS key and least-privilege IAM.

**Session.** In Managed Agents, something that is started from an agent and an environment. The provider has no resource for it. The configuration outputs the values that a session needs, and those values go to the SDK's method for creating a session.

**Scheduled deployment.** The feature to use when Managed Agents sessions should start on a schedule.